A diabetes clinic's quality coordinator wants the latest HbA1c and any mention of neuropathy from each visit note. She needs to say what to look for, and she wants an implausible lab value caught.

The clinical-note-extract skill, from the healthcare plugin in Anthropic's anthropics/healthcare repository, captures this in a schema where each field has the shape `{desc, finding?, check?}`. The `desc` states what to look for in the note's own terms. Setting `finding: true` means the assertion is classified, such as whether neuropathy is present or absent. The `check` tells validation how to test the value and is open-ended:

```
{kind: "terminology"|"range"|"date"|"pattern"|"enum"|..., ...params}
```

Her HbA1c field suits a `range` check, and neuropathy suits `finding: true`. The skill tells Claude to confirm the schema with the user before extracting, so she reviews it first.